# Forum answer: "Can I reuse my own `wait` tool for Claude API async tools?"

> My agent already has a custom tool named `wait` that sleeps. Can it stand in for the wait tool? If not, can I add the real one only while a job is running?

No on both counts.

Async tools, on models that support them, use a dedicated entry:

```json
{ "type": "wait_20261101", "name": "wait", "max_wait_seconds": 600 }
```

Your custom tool isn't counted as the wait tool, and `tools` can't contain both. Rename yours, for example to `sleep_seconds`. The dedicated tool lets Claude wait for a result, where otherwise it could only check on the work over and over or end its turn with nothing to say.

Toggling the entry causes two problems. First, any request whose `messages` contain a running result (a `tool_result` with `"status": "running"`) or a late result (a result sent afterward for that call) must have the wait tool entry. That remains true once every call has ended. Second, adding the entry partway through changes `tools`, which affects prompt caching and preserved thinking. Declare it on the first request of the conversation and keep it on each later request that sends `tools`.

An entry that is always present has side effects to plan for:

- Claude can call `wait` in any response, including one where nothing is running. Your loop has to answer every such call.
- The wait tool is one of the request's tools. Where forced tool use is allowed, a `tool_choice` of `any` can land on `wait` instead of one of your own tools, and a `tool_choice` of `tool` can name it.